**Q: I'm adding Zoom meetings to a React Native app for the first time. How many different tokens do I have to deal with, and where does each one go?**

Two, according to the Zoom plugin, a partner-built Claude plugin kept under `partner-built/zoom-plugin` in Anthropic's knowledge-work-plugins GitHub repository. Its notes on the Zoom Meeting SDK React Native wrapper list these token types:

- `jwtToken`, passed to `initSDK`. This is a Meeting SDK JWT, which is used for SDK authorization.
- `zoomAccessToken`, passed to `startMeeting`. This is a ZAK token, which is used to start a meeting as the host.

Each token goes to a different call. The plugin's security model says that tokens should be generated server-side only.